`read_only: true` on a Claude Tag Bundle credential marks one that the Claude Tag API can neither update nor delete. Credentials of a type that the API is unable to add are one example. The field's spelling varies by SDK: Java and PHP use `readOnly`, while C# and Go use `ReadOnly`. Bundle credentials are the secrets that Claude uses to call outside services from Slack, and the API that manages them is a beta offered only to Claude Enterprise organizations.